The same kind of bug keeps appearing in one translated file after another, and a staff engineer at a logistics firm is tired of watching it get patched one case at a time. Anthropic's Claude Code Migration Kit has a standing rule for this in its `CLAUDE.md`: "Recurring failures move upstream."

Fixing one instance is fine. Once the same failure has been seen twice more, the file tells Claude to stop fixing instances and do three things:

1. Write up which rule in the migration rulebook produced the failure.
2. Queue the rulebook amendment.
3. Propose regenerating the slice of code that the rule touched.

The repeated failure is traced to the rule behind it rather than to individual files. Claude queues the amendment instead of applying it because the rulebook is read-only inside loops; amendments go to the human and are applied between batches.